Async tools on the Claude API let the application answer a slow custom tool's call right away, so Claude keeps working while the tool runs. They are one of several ways to reduce the time that slow tools add to an agent loop. The others are caching the results of repeated lookups, adding timeouts, and moving slow tools off the critical path where the task allows.